**Making Claude Code read an added directory's CLAUDE.md**

Passing a folder with `--add-dir` is not enough for Claude Code to pick up that folder's CLAUDE.md files, its `.claude/rules/` or its `CLAUDE.local.md`. All three stay unloaded until an opt-in is given. For `CLAUDE.local.md`, the session must also keep the `local` setting source, which is enabled unless someone excludes it. The opt-in is the variable `CLAUDE_CODE_ADDITIONAL_DIRECTORIES_CLAUDE_MD`, and its value must be `1`.